**What does it mean for a surface to be "covered" by Access Transparency, and which ones qualify?**

A surface is a product or platform through which your content reaches Claude. It is covered when human access by Anthropic personnel to content from that surface generates `anthropic_access` events, which you read on the Compliance API Activity Feed. Four surfaces qualify:

- The Claude API at `api.anthropic.com` (the Message Batches API and Files API are excluded)
- Claude Code, when it uses an API key
- Claude Platform on AWS
- Claude Models on Google Cloud (Anthropic managed)

Using one of these doesn't give you events by itself. Access Transparency is available to eligible customers and has to be enabled for your organization or workspace.